The Claude desktop app, which includes Claude Code, has downloads for macOS on both Intel and Apple Silicon, for Windows x64, and for Windows ARM64. On Ubuntu or Debian the app is in beta, and it is installed with apt. After installation, open Claude, sign in, and click the **Code** tab to begin using Claude Code.